A sales rep tries to add a plugin source by URL from her plugins page in claude.ai and gets turned away. She sends the help desk a screenshot, asking whether the link is broken.

The wording shows that her Claude Team or Enterprise organization's marketplace allowlist or blocklist refused the repository. A member adding a marketplace from claude.ai/customize/plugins/yours sees one of two messages: "This marketplace isn't on your organization's approved list. Contact your administrator to get it approved." or "Your organization has blocked this marketplace. Contact your administrator."

People who manage plugins get more detail. When a manager uses **Sync from GitHub** or **Sync from GitLab** in **Organization settings** and the repository is refused, the message names both the repository and the list responsible. An Owner edits the lists, `strictKnownMarketplaces` and `blockedMarketplaces`, under **Managed settings** at **Organization settings > Claude Code**.